After swapping in her own hex values, a data analyst named Priya finds that her custom palette no longer shows up in the Claude Desktop app's Code tab, although the app is current and her plugin loads.

The Desktop app may have refused the theme. Her palette lives in a Claude Code mod, a plugin that builds a theme from a few hex colors with the `makeColors` function. To test for a refusal, she asks Claude to run the mod's `makeColors` call. The theme needs fixing if the call throws an error, or if its `problems` list has an entry starting with `Desktop won't paint this theme`. Priya then has Claude fix it. Had she installed the mod, she would send Claude's findings to its author.

With a third-party provider in Claude Desktop v5.11492.5 or earlier, the Code tab keeps its own colors regardless.